# Worked example: reading one deployment run

A developer wants to know which agent version a Managed Agents deployment fired and what triggered it. A call to the Claude API's beta endpoint `GET /v1/deployment_runs` returns this item in `data`, shown with placeholder run and deployment IDs:

```json
{
  "type": "deployment_run",
  "id": "drun_...",
  "agent": {
    "id": "agent_011CZkYqphY8vELVzwCUpqiQ",
    "type": "agent",
    "version": 1
  },
  "created_at": "2026-11-02T14:00:41.117Z",
  "deployment_id": "deployment_id",
  "error": {
    "message": "message",
    "type": "environment_archived_error"
  },
  "session_id": null,
  "trigger_context": {
    "scheduled_at": "2026-11-02T14:00:00Z",
    "type": "schedule"
  }
}
```

**Identity.** The `drun_` prefix marks the run's own unique ID, while `deployment_id` names the deployment behind it.

**Agent version.** The answer is version 1 of `agent_011CZkYqphY8vELVzwCUpqiQ`. The `agent` object captures the agent at the moment the run fired. A concrete version is always present, because a deployment pins both the agent and its version.

**Trigger.** The type `"schedule"` shows that the cron schedule fired this run. Had the developer created a session directly against the deployment, `trigger_context` would read `{"type": "manual"}`, with no `scheduled_at`.

**Timestamps.** The two times describe separate events. At 14:00:00 UTC the cron expression matched in the configured timezone, and `scheduled_at` holds that instant with no jitter applied. The `created_at` value is when the record was persisted. This deployment cannot have a second run recorded for the 14:00:00 slot, since each combination of `deployment_id` and `scheduled_at` has at most one.

**Outcome.** The `error` field is set and `session_id` is null, so no session was created.